In some organizations, attesting to a security control on the Security posture page in claude.ai stores the structured fields but usually offers no way to save a written comment. Where a saved comment does exist, Anthropic stores it. The data-handling setting associated with this combination, fields stored and comments usually unavailable, is the HIPAA-ready Enterprise plan.